New hires at a drone-mapping startup learn from a curated list of good Claude sessions that senior engineers ran on their laptops. The list stores only references and loads each transcript live. An admin has just set a custom conversation retention period of six months.

In the Compliance API these are local session transcripts. Anthropic controls their retention by default, at 6 years. Once the organization sets a finite custom period, control passes to the organization, and that period applies even though it is shorter than 6 years. In organizations with HIPAA readiness enabled, the figure is 30 days.

Raising the period again next spring will not restore anything that has expired in the meantime. The developer should export every transcript on the curated list before its six months run out and serve the onboarding pages from those exported copies.